**Q: What did the prompt look like in Anthropic's retail demo of Opus 5.5? I picture a long, detailed script.**

It was short. The demo, described by Anthropic on November 12, 2026, involved a hypothetical retail company whose revenue growth had slowed. With Claude Opus 5.5 at Medium effort and a folder of material uploaded, the prompt read roughly: "Growth slowed a lot this year. Leadership has a couple of theories about why; they're in [my manager's] note. Everything I have is in the uploaded folder. Please test each of the four theories against the data and tell me which ones hold up." It never told Claude to think hard or which file to check for which theory. It stated the goal and the final output and left the approach to Claude.